Picture a classifier that sends the same long set of few-shot examples to the Claude API with a different item to label at the bottom of each request. If caching covers the entire prompt, no two requests match: every call stores a separate entry and nothing is read back. Reuse happens only when the cached span stops where the common material stops. In prompt caching terms, the `cache_control` breakpoint goes after the last piece of the shared preamble, ahead of the varying question. The same placement applies when the preamble is retrieved documents or fixed instructions.